A bootcamp instructor, Walt, wants to show his class an agent that offers choices as pictures. He has cloned anthropics/claude-agent-sdk-demos and needs the steps to get it on the projector.

The project is the AskUserQuestion HTML previews demo for the TypeScript Claude Agent SDK, which needs Node.js 18+. In `ask-user-question-previews`, he runs:

```bash
npm install
cp .env.example .env
npm run dev
```

After the `cp` command, he opens `.env` and replaces the placeholder with his Anthropic API key. If he has already run `claude login`, he skips the `.env` step, because the CLI's stored credentials are picked up automatically.

He then opens http://localhost:5173, where the prompt field is prefilled with a branding scenario, and clicks **Run**. Generating previews can take a moment because each one is a full HTML fragment, and the status line shows progress while the class waits.